**Q: Suppose a request is murky and fits none of the clear cases. Am I right that the Prior Authorization Review Skill in anthropics/healthcare is set up to pend it?**

That's correct. The skill's rubric, `references/rubric.md`, assigns PENDING to cases that are unclear or uncertain, and its decision table describes this as the "Default safe choice when can't determine". The same rule appears in the rubric's ordered steps, where the medical necessity step ends with: if unclear, PENDING as the safe default. This fits the goal of Lenient Mode, the rubric's default policy, which is to request additional information instead of denying and to approve only when a request is clearly supported.